**LiteLLM in Bedrock mode with the Claude Office add-ins: which endpoints, which URL?**

When the add-in manifest sets `gateway_api_format: bedrock`, Claude for M365 treats the LLM gateway as a native Amazon Bedrock `InvokeModel` pass-through. The gateway must expose two endpoints:

```
POST /model/{model-id}/invoke
POST /model/{model-id}/invoke-with-response-stream
```

The first sends a message and returns the complete response. The second sends a message and returns a streaming response.

The `gateway_url` setting, which holds the gateway's address, must point at the pass-through prefix. On a LiteLLM gateway whose Bedrock pass-through lives under `/bedrock`, the value looks like this:

```
https://litellm.example.com/bedrock
```